"Give AI the context and goals it needs" is a part of AI Fluency for Scientists (beta), a Claude Academy course. It starts from the point that AIs tend to give generic answers unless they have context about the user's work. Learners see what an AI needs to know to be helpful and how to make that context persist between sessions. They end with an AI that already knows their research, methods and goals, plus five experiments to try.